**Q: I read that Managed Agents always thinks with a preset token budget. True?**

*A teammate's old notes say every agent in Claude Managed Agents gets budgeted thinking, so I assumed that holds whichever model we choose.*

Those notes describe Claude 4.5 models only. On them, Managed Agents switches on manual thinking, also called extended thinking, with a fixed budget that developers can't alter.

Choose a model newer than Claude 4.5 and Managed Agents uses adaptive thinking instead. Adaptive thinking is the recommended replacement for extended thinking, and it works with an effort level rather than a `budget_tokens` value. To adjust depth and cost, set effort on the agent's model. Neither case lets you supply your own budget, because `budget_tokens` can be set only through the Messages API.